PostToolUse hooks in Claude Code were changed in version 2.1.319 to cover interrupted turns. When a new message interrupts a turn and a tool call finishes after that interruption, the PostToolUse hooks now run on that tool call. In this situation they are given up to 10 seconds to finish.